**Worried question: if my Claude Code plugin asks for an API token, does it end up sitting in `settings.json` with everything else?**

Not if you mark it. Options that a plugin requests from the user are declared under `userConfig` in `.claude-plugin/plugin.json`, and an option that holds a token or password should carry `"sensitive": true`:

```json
"userConfig": {
  "api_token": {
    "type": "string",
    "title": "API token",
    "required": true,
    "description": "Token for your team's API",
    "sensitive": true
  }
}
```

That flag has two effects. The configuration dialog masks what the user types, and Claude Code saves the value in its credential store instead of in `settings.json`.